Security teams with the Compliance API turned on can map each kind of Claude Enterprise MCP tunnel change to an activity name for alerting. A new certificate authority (CA) appears as `tunnel_certificate_added`, and a revoked one as `tunnel_certificate_revoked`. Creating a connect token or a setup token is logged as `tunnel_token_minted`, while revoking either is logged as `tunnel_token_revoked`. Archiving a tunnel produces `tunnel_archived`.